**Preparing an isolated namespace for CMA sandbox pods**

CMA sandbox pods on Kubernetes have to run under gVisor or Kata, so the RuntimeClass behind the SandboxTemplate's `runtimeClassName` needs the handler `runsc`, `gvisor` or a Kata handler. Mark the namespace with `pod-security.kubernetes.io/enforce: restricted`. Set `networkPolicyManagement: Unmanaged` on the template and confirm that the stored object still has it, because the cluster's copy is the one examined. All three conditions are enforced by the `cma-dispatcher` preflight checks, whichever provisioning path is in use.